A completion badge is the final entry in the outline of Claude Academy's course "Introduction to Model Context Protocol". Listed just ahead of the badge are a quiz, "Final assessment on MCP", and a lesson, "MCP review", where MCP means Model Context Protocol. The quiz and the review lesson belong to the last of the course's four parts, which is named "Assessment and wrap up".